**Q: Listing plugin marketplaces in the Claude API gave me only 20. How do I get the rest?**

Twenty is the default page size for `GET /v1/organizations/plugin_marketplaces`. The `limit` query parameter changes it and takes values from 1 to 1000.

Each response has a `data` array of `plugin_marketplace` objects and a `next_page` field, which is either a string token or null. Send the token back as the `page` query parameter (at most 2048 characters) to retrieve the following page:

```bash
curl "https://api.anthropic.com/v1/organizations/plugin_marketplaces?limit=100&page=page_MjAyNi0wOS0xNlQxNDowNTowOVo" \
    -H 'anthropic-version: 2026-10-21' \
    -H "Authorization: Bearer $ANTHROPIC_API_KEY"
```

The request parameter is named `page` while the response field is `next_page`. Leave `page` out on the first request, since it is optional.